# How to tune an interactive Claude Code terminal session

These steps adjust mouse input, desktop notifications and MCP task waiting through environment variables. Export each one before running `claude`.

**1. Pick a mouse behavior for fullscreen rendering.** To keep your terminal's native copy-on-select, turn off mouse tracking entirely with `CLAUDE_CODE_DISABLE_MOUSE=1`. You can still scroll with `PgUp` and `PgDn`. To keep wheel scrolling and lose only click, drag and hover handling, use `CLAUDE_CODE_DISABLE_MOUSE_CLICKS=1` on v2.1.195 or later. Clicks then no longer position the cursor, expand tool output or open links. Choose one of the two, because `CLAUDE_CODE_DISABLE_MOUSE` takes precedence if both are set.

**2. Keep desktop notifications while you work.** On v2.1.193 or later, `CLAUDE_CODE_DISABLE_NOTIFICATION_PRESENCE_CHECK=1` lets the desktop notification from the `PushNotification` tool reach you even while you type in the terminal or have it focused. The tool's mobile push is a different matter: Anthropic's servers can still suppress it when they detect that you are active.

**3. Wait for MCP task results.** MCP is the Model Context Protocol. With `CLAUDE_CODE_DISABLE_MCP_TASK_BACKGROUND=1`, available from v2.1.304, Claude waits for the result of an MCP task in an interactive terminal session. The wait has a limit while automatic backgrounding is on, which by default still moves the call to the background after two minutes.

**4. Launch.** This example keeps wheel scrolling and applies steps 2 and 3:

```bash
export CLAUDE_CODE_DISABLE_MOUSE_CLICKS=1
export CLAUDE_CODE_DISABLE_NOTIFICATION_PRESENCE_CHECK=1
export CLAUDE_CODE_DISABLE_MCP_TASK_BACKGROUND=1
claude
```

For every session on macOS, Linux or WSL, put the `export` lines in `~/.bashrc`, `~/.zshrc` or your shell's profile file.